**Q: What info should I have ready before I click Enable on Canvas in the Claude for Education admin settings? I'd rather not go hunting mid-setup.**

Gather three values, all of which the settings modal requires:

1. **Canvas Domain**
2. **Client ID**, from Admin -> Developer Keys in Canvas
3. **Deployment ID**, from the Claude LTI app's settings under View App Configurations in Canvas

The modal appears when a Claude for Education administrator opens Organization settings > Connectors, finds Canvas and clicks "Enable." Enter the three values and click "Save Changes." The Claude LTI integration with Canvas LMS should then show as enabled.